Skills that sync from claude.ai were renamed in Claude Code cloud sessions on September 11, 2026, so that they would match how Claude Desktop names them. A skill's short, unprefixed name still worked after Claude Code 2.1.269 as long as no other item used it. The full form that the release gave these synced skills is `anthropic-skills:<name>`, where `<name>` stands for the skill's bare name.